A desktop app for freelance translators must handle contracts saved on the user's laptop. To get a link, the developer has been pushing each file to temporary web hosting first.

That detour is unnecessary. When a PDF lives on the local system or has no web address, Claude's Messages API takes it as base64-encoded data inside a `document` block. In Python:

```python
import base64

with open("contract.pdf", "rb") as f:
    pdf_data = base64.standard_b64encode(f.read()).decode("utf-8")

block = {
    "type": "document",
    "source": {
        "type": "base64",
        "media_type": "application/pdf",
        "data": pdf_data,
    },
}
```

A URL source is meant for the opposite case, a PDF that is already hosted online, such as a published style guide. The platform has the final say: Amazon Bedrock, Amazon Bedrock (bedrock-runtime) and Google-managed Claude Models on Google Cloud accept only base64.